When does an agent's client notice a new token without first receiving a `401`? For a Linked billing customer's OAuth access token kept in a sandbox credentials file (Claude Platform OAuth, beta), the Anthropic SDK goes back to the file as expiry approaches. The window is the final 2 minutes, except in Java, where it is the final 30 seconds. Both windows are measured backward from the file's `expires_at` value.